The Fulfil connector supplies Claude with technical reference material about Fulfil, the ERP for growing e-commerce brands: model schemas, REST API docs and JSON-RPC API docs. With these, according to the Claude marketplace listing, Claude can help write and debug integrations against a merchant's own Fulfil instance. The connector's tool list includes `get_model_schema`, `get_model_rest_api_docs` and `get_model_jsonrpc_api_docs`.